`example` and Pydantic's `ge`, `gt`, `le`, `lt`, `multiple_of`, `max_digits`, and `decimal_places` are keywords outside JSON Schema whose handling in Claude structured outputs depends on position. They return a 400 error only on an object or next to `anyOf` or `$ref`. Anywhere else the API accepts them without enforcing them. Some rules differ on Claude 5.5 and earlier models. This fragment is accepted, and its bound is unenforced:

```json
{ "type": "integer", "ge": 0 }
```